**Legacy Claude artifacts and publishing for storage**

Legacy artifacts are Claude artifacts made in a chat before September 16, 2026, and their storage works only after they're published. While you build and test an unpublished legacy artifact, storage operations won't succeed. New artifacts can store data without being published. Storage here means keeping data between sessions, which is available on Pro, Max, Ultra, Team, and Enterprise plans on Claude on the web and Claude Desktop.